Claude Desktop 20.12914.0 or later applies three more kinds of Enterprise Admin Console change without a relaunch: a change to the model list, turning off Design or Slides, and adding a workspace folder that Claude can write in. The console is Anthropic's hosted tool for managing Claude Desktop 3P configuration. If some other change needs a relaunch, a changed model list and an added folder wait for that relaunch.